Marcus administers Claude Enterprise for a mid-sized law practice. A partner asks him to hook Claude up to the firm's in-house document servers, so he searches the admin settings for a switch to turn on and wonders who actually grants access.

The answer for MCP tunnels, the Claude Enterprise feature that connects Claude to MCP servers inside a private network, is a conversation with Anthropic. The Claude changelog says: "To get access, contact your Anthropic account team."

One condition decides whether that request can go ahead. Tunnels are not available for HIPAA-ready organizations, so Marcus checks how his firm's organization is set up before he writes to the account team. If it is HIPAA-ready, MCP tunnels are not an option. If it is not, he contacts the account team and reads the MCP tunnels docs to get started.